Marcus runs operations for a small furniture importer. Every week he scrolls through a shared mailbox by hand to find supplier messages, and he has asked a freelance developer whether any existing sample code could serve as a starting point for automating the hunt.

The developer points to the email-agent demo in the anthropics/claude-agent-sdk-demos repository. Version 1.0.0, dated 2025-08-01, added support for searching email over the IMAP mail protocol with various criteria, which is the kind of lookup Marcus does manually. That release also came with email search examples and documentation. The developer's first step is to read those examples, see which search criteria they demonstrate, and compare them with how Marcus picks out supplier messages before deciding what to adapt.